# Decision Guide: Recording Uncertain or Awkward Values in the Claude for Manufacturing Profile

The config profile of the Claude for Manufacturing plugin is the Markdown record of a plant's setup. It prescribes what to write when an answer is missing or inconvenient.

**Has a data source's clock not been asked about?** Give it its own row in the `### Source clocks` table, marked "not checked." Never merge it with other sources, because two exports in the same folder can carry `-04:00` and `+00:00`, and a shared row hides exactly that.

**Does a source show a non-zero skew?** Keep it in the table. The skew is a finding, not something to correct away.

**Does a commodity have one approved supplier?** Mark it single source in the `### Approved suppliers` table (Commodity, Approved, Notes), which onboarding Step 8 fills and `supplier-quote-request` reads for candidates. The mark lets supplier skills flag it rather than discover it.

**Is the optional `OEE thresholds` line absent?** The morning report colours its floor view using good at or above 75% and poor below 60%, and says these defaults are not confirmed. The line can be shared or overridden per site.

**Which state fits a commercial rate?** Choose exactly one:

- *Set in environment*: the rates file holds only the variable name, and the value is read at run time.
- *Confirmed*: it holds the value, who gave it and the date, written only after an explicit yes on the approval draft.
- *Placeholder*: it holds the value and its assumption, marked "not confirmed."
- *Not set*: nothing exists to price on, and the gaps list of missing items names it.

**Did the person not know the rate?** Store a placeholder with its assumption. `quote-build` prices on it, labelling every touched line "placeholder rate — not confirmed", while the gaps list names it without the value. Supplying the real number makes it confirmed and removes the marker.